**Q: I only listed URLs in my Claude Code MCP allowlist because I only wanted to restrict remote servers. Local servers are still unrestricted, aren't they?**

They are blocked. An `allowedMcpServers` list made up solely of `serverUrl` entries rejects stdio servers whatever command they run, since the list has no name or command entries for them to match.

The reverse holds too. With a command-only list like this one, an HTTP server such as one named `my-api` is blocked, as there are no name entries to match:

```json
{
  "allowedMcpServers": [
    { "serverCommand": ["npx", "-y", "@modelcontextprotocol/server-filesystem", "."] }
  ]
}
```

Servers that skip the allowlist check, such as `managedMcpServers` entries or the built-in `ide` server, aren't affected in either case.